**From a Sessions API endpoint to its span name**

A `POST` to `/v1/sessions` is traced in OpenTelemetry as `anthropic.sessions.create`, and a `GET` on that path as `anthropic.sessions.list`. On `/v1/sessions/{session_id}`, the HTTP method picks the name: `GET` gives `anthropic.sessions.retrieve`, `POST` gives `anthropic.sessions.update`, and `DELETE` gives `anthropic.sessions.delete`. Archiving a session with `POST /v1/sessions/{session_id}/archive` appears as `anthropic.sessions.archive`. The Anthropic SDK and the Claude API both use these names.